**Q: Rust here. My JSON schema has constraints the Claude API won't take for structured outputs. Do I have to rewrite it by hand?**

Not entirely. Structured outputs make Claude's response follow a JSON schema sent with the request, and the Claude SDKs provide helpers that transform schemas for this feature. In the Rust SDK, passing your schema through `anthropic::json_schema::transform()` before sending it moves constraints the API doesn't support into field descriptions.

Whichever route you take, check the schema that ends up in `output_config.format`. Every object needs `additionalProperties` set to `false`, and unsupported features left in place return a 400 error. Keywords that aren't part of JSON Schema, such as OpenAPI's `nullable`, should be removed as well.